A recipe app's meal-planning agents keep notes in memory store files, and the developer doesn't want to lose them while swapping the sample server API key on self-hosted Claude Managed Agents. His plan is to stop the clients and restart the server at once.

A pause is needed. After stopping clients and any workers of his own, he waits 1 minute beyond the sandbox idle time, which gives sandboxes the chance to save their memory store files. The idle setting depends on the deployment:

| Deployment | Setting | Default wait |
| --- | --- | --- |
| Kubernetes | `sandbox.idleTimeout` | 6 minutes (31 on 0.15.0 or earlier) |
| Docker Compose | `CMA_SANDBOX_MAX_IDLE` in the running release's `.env` | 2 minutes |

If he changed the idle setting, he adds 1 minute to his own value.